A brewery's inventory agent froze moments after a worker picked up its job. The developer found a folder-permission complaint in the worker log and repaired the machine. He now plans to throw the session away and start over, because it still shows no movement.

The session can be revived. In Claude Managed Agents (beta) on a self-hosted environment, a session that turns `idle` with the `requires_action` stop reason shortly after a claim, with no error event, indicates that the worker failed the work item on a memory store mount error. Examples are an unwritable `/mnt/memory` or a directory left over from a killed worker.

Recovery takes two steps in order. First fix the host, as he has done. Then send a `user.interrupt` event to the session. That re-queues the work, and the next claim tries the mount again.